**Still prompted for a tool you already approved permanently**

Claude Code can keep asking permission for a tool even after you told it to stop. Look for an `ask` rule in the project's settings or in your organization's managed settings. Such a rule continues to apply because an `allow` rule held in your local settings file can't outrank it. A local `allow` rule of that kind is what Claude Code recorded when you answered the prompt with "Yes, and don't ask again".